**Q: Project-scope MCP server in Claude Code needs an API key. How do I pass it without committing it?**

Reference an environment variable by name. Project scope means the server is saved in `.mcp.json`, the file in the repository's root folder that every clone receives. After adding the server, open that file, find the empty `env` field in the server's entry, and write the variable with `${...}` around it. For a server that reads its key from `ROOMS_API_KEY`:

```json
"env": { "ROOMS_API_KEY": "${ROOMS_API_KEY}" }
```

The committed file now holds only the variable's name, and the key stays out of the repository. Each teammate must set `ROOMS_API_KEY` in their own shell before starting Claude Code, which fills in the value when the session starts.